**I called `GET /v1/sessions` and got back only some of my Claude Managed Agents sessions. Where did the others go?**

They're on later pages, because this beta endpoint is paginated. Every response carries a `next_page` cursor, a token marking where to continue. Send it as the `page` query parameter on your next request, and repeat until `next_page` is `null`, which signals that no results remain. The `limit` query parameter controls how many sessions each page holds.

Moving backward works the same way: pass `prev_page` as `page`. On the first page `prev_page` is `null`. Cursors are opaque and encode the sort `order` of the request that produced them, so keep `order` unchanged while you follow them or you'll get a 400 error.